**Separating tenants' transcripts in durable storage**

Isolating tenants that share a container covers the place where transcripts are mirrored, in addition to local directories. No two tenants should write to the same storage location; a distinct key prefix for each one, applied inside your adapter, is a way to keep them apart. In the Claude Agent SDK, the adapter that receives the mirrored transcripts is the `SessionStore`, and this rule holds whenever one is passed.